A bioinformatics researcher has Claude Code work through a very large text file, and a script tries to read an enormous stretch of lines in one go. The read is refused, and she wants to know whether something is broken.

The refusal is deliberate. Claude Code 2.1.329 changed Code Mode, where Claude runs scripts that make tool calls, to refuse a script's read of a line range over 256 MiB, because such a read could use gigabytes of memory. The same change fixed reads of very long lines timing out.

One restriction was lifted in that release. Code Mode used to refuse a script that declared its own `log`, `preview` or `sleep`. Version 2.1.329 changed it to run such a script.